**Permission mode in Claude Code**

The permission mode is a setting of a Claude Code session. It determines which actions Claude is allowed to take without first asking the user. The mode is not fixed when the session starts: pressing `Shift+Tab` at any time switches the permission mode of the session that the user is in. The shortcut cycles through the modes, so repeated presses move from one to the next.